**Q: What did Anthropic add to its API for agent builders in May 2025?**

On May 22, 2025, Anthropic announced four new capabilities on the Anthropic API for building more powerful AI agents. The code execution tool lets Claude run Python code in a sandboxed environment. The MCP connector links Claude to remote Model Context Protocol (MCP) servers. The Files API lets developers upload documents once and reference them across conversations. The fourth addition was the ability to cache prompts for up to one hour. All four were made available in public beta on the Anthropic API at the time of the announcement.